Working with Qlik Cloud apps and dashboards from Claude relies on a set of named tools. On the app side there are `qlik_create_app`, `qlik_describe_app` and `qlik_cancel_app_reload`. For dashboard work the names include `qlik_create_sheet`, `qlik_add_chart` and `qlik_add_filter`, along with `qlik_clear_selections` and `qlik_describe_exclusion`. Each name begins with `qlik_`, the prefix shared by the Qlik MCP tools shown on the Qlik listing in the Claude Marketplace.